Step 4B of Task 4 in the initiating-coverage skill, part of the equity-research plugin in Anthropic's financial-services repository, is an optional step. It adds 1-10 charts on top of the 25 required ones, bringing the total to 26-35. The extra charts provide additional visual storytelling and help the report meet the density target set for Task 5, "1 chart per 200-300 words".